Zero data retention gained a matching Workspace value in the Anthropic Go SDK on 2026-12-18. The change was an API addition that shipped in version 2.25.0 of anthropic-sdk-go. The new value is spelled `none`, and it belongs to the Workspace setting named `safeguards_storage`.